Elena, a release engineer, has a project helper in Claude Code whose file defines three tool servers, and none of them appears when it runs. She suspects the folder isn't trusted, but she doesn't know which path Claude Code is checking.

The debug log answers that. Inline MCP servers, those defined within an agent file's `mcpServers` field, need folder trust when the file comes from a project's `.claude/agents/` or from an `--add-dir` directory's `.claude/agents/`. Until that folder is trusted, Claude Code skips every inline server in the agent file, which explains why all three are missing together.

It also writes the exact key for `~/.claude.json` to the debug log, in this form:

```text
projects["<path>"].hasTrustDialogAccepted
```

The logged path tells Elena precisely which folder lacks trust. Claude Code versions before v2.1.238 loaded such servers with no trust check.